**DeleteCredential and ArchiveCredential side by side**

DeleteCredential deletes one credential from a vault, whereas ArchiveCredential archives it. A credential in Claude Managed Agents (beta) is an individual secret stored inside a vault, and the API keeps the two actions apart:

```
DELETE /v1/vaults/{vault_id}/credentials/{credential_id}            DeleteCredential
POST   /v1/vaults/{vault_id}/credentials/{credential_id}/archive    ArchiveCredential
```

Their vault-level counterparts, DeleteVault and ArchiveVault, follow the same pattern of method and path.